Every Monday, a sales coordinator at a furniture wholesaler exports the latest figures from another tool and pastes them over last week's numbers in his spreadsheet. He would like to stop repeating the export.

Connected sheets in Claude Sheets are built for this routine. Claude Sheets is the spreadsheet that Claude creates on request in a chat, with tabs and formulas that a team can keep editing. Anthropic named connected sheets among the features newly usable when Claude Sheets became generally available.

The method has two steps. First, the coordinator fills a tab from a connector, provided his data is available through one. After that, he refreshes the tab with a click whenever he wants current figures. The refresh replaces the repeated export: in the changelog's words, he can "refresh it with a click instead of exporting the data again."